A "WARNING N not scored" badge in a hillclimb `report.html` refers to attempts left out of a variant's means. Two sources feed the count: failures logged in `errors.jsonl` and rows with `status:truncated`. In the hillclimb/v2 `state.json`, the numbers live in the variant's optional `errors` object, which has the properties `total`, `by_class` (a map from class to count) and `truncated`.